Inlining is a required step for some MCP tools before they can be declared as custom tools in Claude Managed Agents (beta). The API refuses any `input_schema` that holds a reference keyword like `$ref`, at whatever depth, so each referenced schema has to be written out in place. The tools affected are those whose generator, Pydantic for example, factored their schemas into `$defs`.